# How Claude Code Can Be Steered

Anthropic's article "Steering Claude Code: when to use CLAUDE.md, skills, hooks, and subagents," dated June 18, 2026, counts seven methods for instructing Claude's behavior in Claude Code: CLAUDE.md files, rules, skills, subagents, hooks, output styles, and appending the system prompt.

The methods differ along three lines. The first is timing, meaning when an instruction loads into context. The second is persistence, meaning whether the instruction lasts through a long session in which Claude Code compacts the conversation; the article calls this compaction behavior. The third is how much authority the instruction carries.

Anthropic gives each method its own job. CLAUDE.md files supply always-on project context, and rules state hard constraints. Skills hold reusable procedures, subagents take on delegated work, and hooks provide deterministic automation. Output styles and system-prompt appends both make global changes.

In Anthropic's account, every method trades context cost against authority. Output styles illustrate the costly end of that trade. An output style is injected into the system prompt at session start and overwrites the default system prompt. It is never compacted, and its context cost is high because it occupies the context window. Anthropic recommends output styles for significant role changes, such as turning a code assistant into a general assistant.

All seven methods influence Claude's behavior, but Anthropic separates them from two other dials. The choice of model and the choice of effort level control how capable Claude is and how hard it works.